Dispatchers at a courier firm see a "second opinion" column in their route planner. The model that builds routes asks another model for guidance, and the code copies that guidance into the column.

This is the advisor tool, which is in beta: the working model is the executor, and the model it consults is the advisor. With a Claude Opus 4.8 executor, the firm could choose an advisor that returns plaintext advice, such as Claude Opus 4.8.

A Claude Fable 5.2 executor accepts only Claude Fable 5.2 or Claude Mythos 5.2 as advisor, and any other returns a 400 error. The advisor's `model` becomes `claude-fable-5-2` or `claude-mythos-5-2`; Claude Mythos 5.2 is limited to organizations verified through Anthropic's verification programs. Both return the advice encrypted, as an `advisor_redacted_result` block whose text the client can't read. The firm must remove the code that fills the column from the advice text.